**The server chart goes first on newer GKE versions**

The server chart, `cma-server`, is the first thing to upgrade when a self-hosted Claude Managed Agents release upgrade coincides with the Agent Sandbox `v1beta1` migration on GKE 1.36.3-gke.1767000 or later. The sandbox chart doesn't then get the upgrade guide's `helm upgrade`. Its place is taken by the migration path for the cluster's version: below 1.37.2-gke.1325000, hold automatic upgrades and move immediately; from 1.37.2-gke.1325000 on, recover the cluster and don't start with the move.